`session_id` is the label to look for in dispatcher log lines when you prepare a Kubernetes upgrade of self-hosted Claude Managed Agents from 0.16.0 or earlier. The dispatcher manages an environment's sandboxes. In each line that contains "could not check the claim's session" and "403 Forbidden", the value after `session_id` names a session whose `/workspace` volume is at risk. These lines are written every 5 minutes, so wait and repeat the command (replacing `cma` with the environment's namespace) if one is absent.

```bash
kubectl -n cma logs deployment/cma-dispatcher --since=6m \
 | grep "could not check the claim's session" | grep "403 Forbidden"
```